**A 409 after resending a Claude Tag domain request**

After a timeout or a 5xx response, a client may not know whether its new allow or block entry for a Claude Tag Bundle was saved. Resending the same request is permitted in both cases, and a 409 in reply signals that the entry had been stored. This retry behavior belongs to Create Bundle Domain, the beta organization endpoint of the Claude API at `POST /v1/organizations/claude_tag/bundles/{bundle_id}/domains`.